# On-call runbook: a wave of 400s with well-formed requests

Use this when Claude API traffic fails with 400 although the JSON is valid. Start by measuring how many requests fail.

**Branch A: all of them, even a one-line prompt.** Check the model and the organization's data retention. With zero data retention (ZDR) or fewer than 30 days of retention, Mythos 5/5.1/5.2, Fable 5/5.1/5.2 and Claude Opus 5.6 (unless authorized) refuse every request, and editing the payload changes nothing. Route traffic to a model that has no such requirement, for example `claude-opus-5-5`, unless the user decides to turn retention on.

**Branch B: only continuing conversations,** with `Invalid signature in thinking block ... bound to a different conversation`. Something altered earlier turns and resent them with thinking blocks. Every account sees this on Claude Sonnet 5.6, Claude Opus 5.6, Claude Mythos 5.2 and Claude Fable 5.2. With preserved thinking it also affects Claude Haiku 5.5, Claude Sonnet 5.5, Claude Opus 5.5, Claude Mythos 5.1 and Claude Fable 5.1.

Unblock each conversation once by stripping thinking blocks and resending:

| History contains | Remove |
|---|---|
| `role: "system"` messages, or two same-role messages in a row | Every thinking block |
| Neither | The block named in the error and all thinking blocks after it |

Leave text and tool calls in place in both cases.

Then open a ticket to make the transcript append-only. Four mechanisms stand in for edits: mid-conversation `role: "system"` or tool-change messages, turn-scoped `clear_at` reminders that are never deleted, server-side context editing, and summary-only compaction.